On Claude Mythos Preview, thinking has no off setting, because the model always thinks. A Claude API request to it that contains the field below is answered with a 400 `invalid_request_error`:

```json
"thinking": {"type": "disabled"}
```

The recommended replacement has two parts. Delete `thinking` from the request, which leaves the model in its default adaptive mode, and lower the effort level, which is set in `output_config.effort`.